**One printed line from many queries**

Sometimes the answer a user wants is a single line, although producing it takes several database lookups. A model such as Claude Sonnet 5 can write Python that runs the lookups inside code execution, keeps the totals in a dictionary and prints just the aggregate:

```python
results = {}
for region in ["West", "East", "Central"]:
    rows = json.loads(await query_database({"sql": f"<sql for {region}>"}))
    results[region] = sum(row["revenue"] for row in rows)

top_region = max(results.items(), key=lambda item: item[1])
print(f"Top region: {top_region[0]}")
```

Here `query_database` is your own tool. The pattern is called batch processing with loops, part of programmatic tool calling on the Claude API with `code_execution_20260120` or later.